A regional sales director forwards a prospect briefing to her team, and one rep asks whether the suggested questions at the end came from the data provider or were written by the AI.

The briefing should answer that itself. In the Sales/BD (business development) template of the S&P Global plugin's tear-sheet skill, the Conversation Starters section holds 2-3 talking points synthesized from the data earlier in the document. The template states that this section is Claude's synthesis, not raw data from the tools, and it tells Claude to label it clearly.

The label lets the rep distinguish Claude's composed questions from retrieved material. The plugin's README adds a general warning that generated outputs and data are not guaranteed to be correct: "Always verify outputs generated by an LLM for correctness."